**Questions from an Organization Owner about adding Owkin to Claude**

*A research group asked me to enable "Owkin". What is it?*
The Owkin connector lets Claude work with Pathology Explorer, Owkin's AI agent that makes H&E pathology slides from the TCGA database queryable.

*How do I add it for my organization?*
On Claude Team and Enterprise plans, an Organization Owner navigates to Admin settings > Connectors, clicks "Browse connectors", clicks "Owkin", and finishes with "Add to your team".

*Which of my colleagues is it meant for?*
It targets pharma researchers and healthcare providers, with the condition that it is for Research Use Only. Groups that fit include companion diagnostic development, digital pathology research, drug development and biomarker discovery, novel drug discovery, and translational and immuno-oncology research.

*What would an immuno-oncology team do with it?*
One use is refining patient stratification, which means identifying patient subgroups that generalist models miss. Pathology Explorer profiles 6 cell types, including understudied populations like neutrophils and eosinophils, and its spatial organization analysis characterizes structures of the tumor micro-environment. A researcher could ask Claude for Lung Adenocarcinoma cases in TCGA with low immune infiltration, looking for patients who might be resistant to immunotherapy.

*And a biomarker team?*
They can assess whether an H&E based marker is prognostic. Claude runs a survival analysis in which patients are split by a feature such as a particular cell density or a spatial score. Asking whether plasmocyte density is associated with overall survival in bladder carcinoma is a typical case.